Desktop, mobile, Slack and a team's existing issue tracker are the four places a Claude Marketplace listing names when it says its AI coding platform works where people already work and integrates with the tools they already use. The listing goes further and claims that anything in a team's toolchain can be used by the platform, which is Grok Build.